Tired of adding hosts one at a time, an administrator named Oksana considers allowing `*` for her Claude Code self-hosted runners and attaching a long-lived token to the connector.

For sessions behind the self-hosted Agent Proxy (public beta), both shortcuts widen access too far. The proxy connects to private address ranges, so the Claude Tag bundle that applies to those sessions should list specific hosts and avoid `*` or any broad wildcard.

Oksana narrows the bundle in three ways:

- She names each host that sessions need.
- She gives the custom connector only the **Allowed websites** entries and path prefixes it needs, and leaves the Anthropic API's host out.
- She keeps each credential short-lived.

These limits apply when she adds a credential and when she relies on an existing bundle.